Emergent, an AI coding platform that uses Claude, went commercial at the start of June. According to Anthropic's customer case study, it reached $25M in annual recurring revenue (ARR) within 4.5 months of that commercial launch. The case study also reports that more than 2 million users were able to build applications on Emergent without coding knowledge, and that thousands of real businesses launched through the platform.